# Anatomy of a Safety Notice, line by line

A Safety Notice is a message that Anthropic sends about one or more of an organization's Safety Cases, or about the organization as a whole. (A Safety Case lists flagged messages for a team to investigate and respond to.) The Safety Cases API, which is in beta within the Compliance API, returns each notice in this shape, shown here without its `message` text:

```json
{
  "type": "compliance_review_notice",
  "id": "rvn_01Jt5Yw2MnQx8VbK4zRcHd6F",
  "organization_id": "abcdef01-2345-6789-abcd-ef0123456789",
  "case_ids": ["rvc_01Hq3Zt8KpWv5NcR2yLbXs7D"],
  "kind": { "type": "response_requested" },
  "created_at": "2026-11-27T18:00:00Z",
  "respond_by": "2026-11-30T18:42:07Z"
}
```

**`type`, `id`, `organization_id`.** These identify the object and its organization. A Safety Notice file has the same fields except that `type` and `organization_id` are gone and `schema_version` is added.

**`case_ids`.** The Safety Cases that the notice names.

**`kind`.** An object whose `type` decides the reply. For `response_requested`, the answer is a response to the Safety Case itself. For `question`, the team contacts its Anthropic account team. The value `warning` marks a warning.

**`created_at` and `message`.** The creation time and Anthropic's wording.

**`respond_by`.** The time by which Anthropic asks for an answer. It holds `null` when the notice carries no deadline.

Two limits apply to code built on this shape. First, the list of kinds is open: Anthropic can add kinds, just as it can add fields, `policy_categories` values and `enforcement_action` types elsewhere in the API, and a parser should accept those it doesn't know. Second, notices aren't a dependable reminder of open work. An open Safety Case with no file in the organization's Case bucket gets no automatic reminder, so track open cases from the Safety Cases themselves.